**CQL operators and sorting in Confluence**

Confluence Query Language (CQL) has ten operators for comparing a field with a value: `=`, `!=`, `~`, `!~`, `>`, `>=`, `<`, `<=`, `IN` and `NOT IN`. The tilde means contains, or a fuzzy match. Clauses are joined by `AND`, `OR`, `NOT` and parentheses, and `ORDER BY <field> [ASC|DESC]` sorts the results. The API reference in the confluence plugin of Anthropic's claude-tag-plugins repository gives this example:

```
type = page AND title ~ "onboard*" ORDER BY lastmodified DESC
```